**I assume scaling AI in a retail business mostly means training the tech-savvy staff. Is that what Anthropic recommends?**

No, its advice is broader. Anthropic's Enterprise AI Transformation Guide for Retail says that scaling success depends on building deep AI capability in every role across the retail organization. Because different audiences need different learning journeys, it describes four of them: one for executive leadership, one for middle management, one for frontline teams, and one for power users and champions. The technically inclined staff fit that last group, which gets deep technical training, but they are only one of the four audiences.